# Troubleshooting: a tool call contains values the user never gave

**Applies to:** custom tools in the Claude API, meaning tools whose schema you write and whose calls your application runs.

**Symptom.** Your `get_weather` tool requires a `location` parameter. A user types "What's the weather?" and names no place. Instead of a clarifying question, the response holds a `tool_use` block, the structured call in which Claude names a tool and its arguments:

```json
{
  "type": "tool_use",
  "id": "toolu_01A09q90qw90lq917835lq9",
  "name": "get_weather",
  "input": { "location": "New York, NY", "unit": "fahrenheit" }
}
```

Neither New York nor Fahrenheit came from the user.

**Cause.** The prompt did not hold enough information to fill every required parameter, and Claude guessed. Anthropic describes this tendency by model family and not by individual version. Claude Opus is much more likely to notice the gap and ask the user for the value. Claude Sonnet might ask too, but it might instead infer a reasonable value, so guessed inputs are particularly associated with that family.

**What to try.**

1. With Claude Sonnet, prompt the model to think before it outputs a tool request. Asking for the missing value is more likely under that condition.
2. If you want a clarifying question, consider Claude Opus.
3. Do not build on the guess as a dependable default. This behavior is not guaranteed, especially for more ambiguous prompts and for less capable models.

**A related setting.** Strict tool use, enabled by adding `strict: true` to a custom tool definition, makes Claude's calls follow your schema. It concerns conformance to the schema. If `location` is defined as a string, a guessed "New York, NY" is still a string that fits that definition.